Suppose an agent lists a directory on a server in your data center. The command runs locally, and its output then travels to Anthropic's Managed Agents service so that the model can read it. The same path applies to the conversation history. In Claude Managed Agents (beta), this holds for both environment types: the Anthropic-run cloud environment and the self-hosted sandbox, where tools run on your infrastructure. Picking the self-hosted sandbox therefore does not keep the conversation off Anthropic's systems.